**Questions about the security claims of SEP-1024**

SEP-1024 is a Final, Standards Track proposal for the Model Context Protocol (MCP), created on 2025-07-22. It requires MCP clients that support one-click configuration of local MCP servers to get user consent through a dialog before running an install command.

**Which threats does it claim to address?**
There are four: arbitrary code execution, social engineering, supply chain attacks and privilege escalation. The proposal also states that some risk persists after the controls are applied.

**How does a dialog help against social engineering?**
Users can grow comfortable running anything labeled an MCP server. The dialog forces a conscious review of the command before execution. That review can still fail, because advanced attackers may obfuscate a command so that it seems legitimate.

**If review can fail, what else does the proposal suggest?**
It recommends further security layers and gives sandboxing and signatures as examples. These sit on top of the mandatory dialog, which cannot stop a user from approving a bad command or being fooled by a disguised one.

**Are those layers the only mitigation?**
No. SEP-1024 also relies on clear warning language inside the consent dialog, along with continuing security research and community awareness.

**Is there sample code for a compliant client?**
SEP-1024 provides none. Its reference implementation is marked N/A.

**Does SEP-1024 still define the rules?**
It is preserved as a record of the design that was accepted. Protocol changes made after finalization appear in the current MCP specification and its changelog, which are authoritative.